A Go developer working on a helpdesk ticket triage agent sends a vault credential request from a program inside the agent's sandbox. The product uses Claude Managed Agents (beta, header `managed-agents-2026-04-01`) with a cloud sandbox on `limited` networking. The Claude API answers with status 403 and a message starting:

```
Requests sent from a sandbox with restricted network access are not allowed to set
```

This opening identifies a vault credential request that failed because of what it set in `auth`. In the Go SDK, as in C#, that field is named `Auth`. The error belongs to the restrictions that the Claude API applies to calls from `limited` sandboxes, so extending `AllowedHosts` leaves it in place. The developer should move the vault credential call out of the sandbox and send it from code running elsewhere.